The prerequisites for Google Workspace single sign-on (SSO) in Claude cover roles on both sides and the domain. In Claude, the person doing the setup needs the Owner or Primary Owner role on a Team or Enterprise plan, or the Admin role in a Console organization. In Google Workspace, Super Admin access is required. The organization's domain must also be verified already in the Claude organization's settings.